**Step one runs in the code execution tool, step two runs in my client-side bash tool. How do values get across?**

They cross only when they are written into the next tool call. The Claude API's code execution tool runs in Anthropic's sandboxed container, while your bash tool runs in an environment you control, and variables, files and state don't carry over between them. Tell the model both points in the system prompt:

```text
When multiple code execution environments are available, be aware that:
- Variables, files, and state do NOT persist between different execution environments
- If you need to pass results between environments, explicitly include outputs in subsequent tool calls rather than assuming shared state
```

For example, a total computed in the sandbox should appear as a literal value in the bash command that follows.